With both a test OAuth app and a live one in the Claude Console, it matters which one you open. The first check of the flow happens on your test server. Once your changes are deployed to the authorization server behind your listing, you run the claude.ai test page from the live server's app, and afterwards you ask Anthropic for a review from that same app. The test app isn't used for either of those later steps. That sequence is how you roll out sign-up from your connector, the **Continue with Claude** dialog box in the Signing in with Claude beta.